Three private IPv4 blocks mark the limit of what a default MCP tunnel can reach on your side: `192.168.0.0/16`, `172.16.0.0/12` and `10.0.0.0/8`, the ranges defined by RFC1918. A destination outside them is not dialed unless the proxy's configuration is changed, and the hop to the upstream MCP server supports no IP version other than IPv4. The reason for the address limit is protection against server-side request forgery (SSRF). The component that enforces it is the tunnel proxy, part of MCP tunnels on Claude Platform, which are in research preview.